`configs.zoom.enabled` controls the zoom member of the Claude Messages API computer toolset (`computer_toolset_20260801`). Zoom starts out enabled, like every other member of this toolset, so a request needs no configuration to offer it. Setting the value to false disables zoom, and disabled members are removed from the schema the model is served.

```json
{
  "type": "computer_toolset_20260801",
  "configs": {"zoom": {"enabled": false}}
}
```